The test suite for a freight-quoting service fakes network responses so that tests never call Claude for real. After the team upgrades its Python client library to the new major version, the fakes stop intercepting Claude requests, and the tracing dashboard shows no Claude traffic.

The cause is the HTTP layer. In the `anthropic` Python SDK 1.x, it moved from `httpx` to `httpx2`, the maintained fork of `httpx`. Mocking and tracing tools that patch `httpx` silently stop seeing SDK traffic.

To find affected code, the team searches for `import httpx` and `from httpx`, which mark modules that may hand `httpx` objects to the SDK. It also searches for mocking tools (`respx`, `pytest_httpx`, `vcr`, `MockTransport`) and instrumentation (`HTTPXClientInstrumentor`, Sentry's `HttpxIntegration`). Each hit goes on the upgrade checklist.